**Each tool call in my booking bot depends on the result of the previous one. Is there a request setting that caps Claude at a single call?**

Yes. Set `disable_parallel_tool_use: true` inside the `tool_choice` field of your Claude API request. Parallel tool use means Claude calling several tools at once, and this flag turns it off so that Claude uses at most one tool. The API gained the option on October 3, 2024.

Check the placement first if it doesn't seem to work: the flag belongs within `tool_choice`. Also note that "at most one" is a ceiling, so it allows for a response in which Claude calls no tool at all, and your booking logic should handle that case.